**`availableModels` and `enforceAvailableModels` in Claude Code**

In managed settings, the configuration that administrators deploy as `managed-settings.json`, these keys restrict which models Claude Code sessions can use. `availableModels` is the list of permitted models, and `["opus", "sonnet"]` allows only Opus and Sonnet models. `enforceAvailableModels`, when `true`, makes the Default model option obey that list too. Both keys sit at the top level of the file.

```json
{
  "availableModels": ["opus", "sonnet"],
  "enforceAvailableModels": true
}
```